**Q: I'm new to writing any kind of policy. What does a personal AI use policy need to cover, according to Claude Academy's AI Fluency for Creative Work course?**

Three questions anchor it. The first is where AI fits in your work and where it does not. The second is what you disclose, and to whom. The third is when you will revisit the policy. The exercise "Your Personal AI Use Policy" turns each question into a task: you decide AI's role across your modes of work, set disclosure commitments by audience, and name the triggers that will send you back to the policy.